# Troubleshooting: Claude Tag and call recorder transcripts

These entries assume that your call recorder posts transcripts in a project channel, and that Claude Tag has a standing responsibility (an instruction sent once in the channel) to post decisions and action items and file tickets for each one.

## The recorder posted a transcript and Claude stayed silent

Check the channel's Respond automatically setting, also called proactive replies. While it is off, Claude answers only when a person tags it, and it ignores the recorder's posts. That lasts until someone in the channel switches the setting on again. If the setting is already on, confirm that the recorder's post contains @Claude, because Claude picks up the transcript posts that tag it.

## You are unsure whether to ask for tickets

Look at the tracker connection that Claude has in this specific channel. A request to file tickets belongs in your instruction only when that connection can create them. When the tracker has more than one board, the instruction should also name the board you mean.

## An action item has the wrong owner or date

Reply in the thread under Claude's notes with the correction in ordinary words, for example "The pricing follow-up is mine, not Dana's." Any person in the thread can do this. Claude then updates the ticket and the published notes page so that both match the correction.

## You want to try Claude Tag in a channel that does not have it yet

Start by adding @Claude to the channel, and see what it can read there before you assign it the transcript job.